**`.map()` on batch results?**

*Experienced JS dev, new to Claude. I awaited `client.messages.batches.results(batch.id)` in the Anthropic TypeScript SDK and assumed I'd get an array to map over. How am I meant to walk it?*

Use async iteration. Loop over the returned value with `for await`, and treat each `entry` as the outcome of one request in the Message Batch. Test `entry.result.type` first, and read the message only when the type is `"succeeded"`:

```typescript
const results = await client.messages.batches.results(batch.id);
for await (const entry of results) {
  if (entry.result.type === "succeeded") {
    console.log(entry.result.message.content);
  }
}
```

Claude's reply for that request is in `entry.result.message.content`. Run this after the batch has been processed, which is when its `processing_status` is `'ended'`.